**Does a `system.message` event need repeating every turn?**

*My Claude Managed Agents session writes release notes. Halfway through, the editor wants British spelling from now on. Do I resend that rule each turn, or just patch the agent's system prompt?*

Send it once, as a `system.message` event. That event is how Managed Agents delivers a system instruction mid-session. It takes effect on the turn where you send it and remains in force on every turn after that, so the British-spelling rule needs no repetition.

Patching the prompt isn't an option, because the agent's own `system` field cannot change during a session. Check your model too: mid-conversation system messages work only on select models, such as Claude Opus 5.6, Claude Sonnet 5.6 and Claude Haiku 5.5 on the Claude API.